A production planner needs to know how many gears to hold back after three failed inspection, and what the hold figure rests on. The nonconformance report (NCR) defined by the NCR contract in Anthropic's claude-for-manufacturing plugin separates these numbers. `qty_suspect`, a required number, records the scope and not just what was found, so it can exceed the three rejects. The required `scope_basis` enum states what the scope is drawn around and takes one of five values: `single_part`, `lot`, `production_run`, `production_window` or `widened_incomplete_traceability`. A required boolean, `traceability_complete`, records whether traceability is complete; where it is incomplete, the scope widens. The planner reads `qty_suspect` for the quantity, `scope_basis` for its boundary and `traceability_complete` to see whether the records fully support it.